Consider an MCP server with three scopes, and so three realm roles in Keycloak. Checking them for a self-hosted Claude Managed Agents deployment takes three passes. In each pass the test agent's user loses a single role, the agent calls a tool that depends on it, and the deployment log of that session must show `did not accept`. This is the role removal test. The other three test changes can stop any agent, and this one can't.